An IT administrator is handed a draft trial protocol and asked whether the hospital's systems match what it promises about protecting study data. The draft came from the clinical-trial-protocol skill in Anthropic's anthropics/life-sciences GitHub repository, whose data security guidance for Section 10.9 gives him a list to compare against.

For electronic systems, data is stored on secure, password-protected servers and encrypted during both storage and transmission. Access is role-based, with unique user IDs. Audit trails are 21 CFR Part 11 compliant: the system logs all data entries, modifications and deletions with user ID and timestamp. Backups are regular and automated, and a disaster recovery plan is in place.

Paper is covered as well. Source documents, meaning the original clinical records, and regulatory documents are stored in locked cabinets, and only authorized site personnel have access to them.